Capital letters matter when an administrator of a third-party (3P) Claude Desktop deployment enters the name of a plugin's server in the configuration: the name should be copied as the plugin itself declares it, with no change of case. Claude Desktop v5.11492.0, released on 2026-11-12, added this instruction to the help for `managedMcpServers` and `orgPluginSettings`.